More than a remote likelihood of a material misstatement is the test for treating an account as significant in SOX 404 scoping. The misstatement can be material on its own or in aggregate. Scoping, where this test applies, is the step that identifies significant accounts and their relevant assertions before risks are assessed and controls are tested. The definition comes from the `audit-support` skill in the finance plugin of Anthropic's `knowledge-work-plugins` repository, which adds that auditors ultimately assess significance and materiality.